AI Fluency for Scientists, a beta Claude Academy course, supplies a prompt for finding out which visualizations Claude could make from a dataset. Send it in the chat where the data file is attached:

```
What could you show me from this data that I might not know you can make? Give me three ideas, including 3D, animated or interactive figures. For each one, say what I would see that I can't see now.
```

You then pick the most interesting idea for Claude to build.